**Row menus in Claude Tag's Claude's access table**

Rows in the **Claude's access** table, which lists what reaches a Claude Tag place (the **Slack** page, a workspace, or a channel), don't all have a menu. A plugin, skill, or domain whose row reads **Added here** has one, and that menu removes the item. A connector's row has no menu; selecting the row opens the connector's page, where **Assign access** controls where the connector applies. A repository's row has no menu either, and where a repository applies is handled through GitHub access configuration.